**Q: Can Claude Code write my commit messages? I'm picky about how they read.**

It can, and you can ask for the message in your own style. This comes at the end of the Commit step in Claude Code's Explore, Plan, Code, and Commit workflow. First test the changes yourself. Next run a subagent code reviewer, which views the codebase without the bias the main agent might have picked up during the session. After that review, have Claude generate a commit message written the way you write them. Then push the code and repeat the workflow for your next feature.